**Is CloudFormation mandatory for Enterprise Frontier Safeguards storage on S3? Our shop avoids it.**

No. Customer-owned storage in Enterprise Frontier Safeguards (EFS, in beta) keeps a workspace's Sealed Safety Data in your own bucket, and there are three routes to building its AWS resources:

- Deploy a CloudFormation stack.
- Apply a Terraform file.
- Create the resources with your own tooling, copying the settings from the CloudFormation template.

Even the third route needs the CloudFormation template as its reference, although you never deploy it. Whichever you pick, the starting point is the same: the **Create in AWS** step of the **Connect storage** dialog in the Claude Console. With CloudFormation or Terraform, a single file creates the bucket, the KMS key, and the IAM roles. With your own tooling, you create each one yourself.